**Message threads: what improves and what stays the same**

Message threads (beta) let the Claude Messages API store a conversation briefly so that later requests send only new messages. Two things improve in long multi-turn loops. Request bodies stay small, and time to first token, the wait before the first output arrives, stays lower and steadier as the conversation grows. A thread does not shorten the wait in every situation. Two things do not move at all: pricing is the same as without a thread, and so are rate limits.